A construction estimating tool has Claude Sonnet 5.5 total material quantities from a bid document and return them through structured outputs, the Claude API feature that makes the response text JSON matching a schema. A wrong figure can lose a contract, so the developer cares more about accuracy than tokens, and he would prefer to leave his system prompt alone.

Setting effort to `xhigh` with adaptive thinking suits him. On JSON tasks that need a few steps of working out, this combination gives Claude Sonnet 5.5 its highest accuracy, and it does so even without the prompt line "Think the problem through before you answer."

The cost is more output tokens than at `high`. Thinking counts toward `max_tokens`, so he leaves room for both thinking and JSON. The `between_tools` thinking type isn't an option here, since pairing it with `xhigh` returns a 400 error.